**Q: Everyone needs a Claude account before they can tag Claude in a Slack channel, correct? Half our workspace doesn't have one.**

Not under the default. For Claude Tag, which is Claude working in your team's Slack on a Team or Enterprise plan, the `Who can tag Claude` setting starts on `Anyone in your connected Slack workspaces`. With that option, anyone in the workspace can use Claude Tag in channels whether or not they have a Claude account. It also reaches beyond your company: in a Slack Connect channel where Claude Tag answers, the other company's people can use it too. The setting lives on the Claude Tag page, at claude.ai's Organization settings › Products › Claude Tag, where you can choose a more restrictive option.